**Q: I run a team that lives in contracts and slide decks, and nobody here programs. I assume Anthropic's "Deploying Claude across your organization" guide is really meant for engineering managers, so I can skip it?**

That assumption is mistaken. Anthropic's guide to deploying Claude Cowork opens by addressing a reader who leads "a team that doesn't write code." It describes that team's work as contracts, decks, financial models, pipeline reviews, regulatory filings and executive reports, so a group working on contracts and decks is the audience it names. The guide's subject, Claude Cowork, brings to the desktop the kind of agent capability that Claude Code gave developers at the command line, and the guide explains how to deploy it across a business function.